A `plugin_marketplace` object in the Plugins API (Claude Enterprise only) describes one marketplace that Plugins live in. Its `type` is always `plugin_marketplace`, its `id` begins with `marketplace_`, and `created_at` is an RFC 3339 timestamp. `owner` is the organization, or the member whose personal marketplace it is. `name` stays fixed for the marketplace's lifetime. These fields, excerpted from a List Plugin Marketplaces response, look like this:

```json
{
  "id": "marketplace_01HxQ3v9KpZ2mTn8RwLc4Ys7",
  "created_at": "2026-03-14T09:26:53.589793Z",
  "name": "engineering-tools",
  "owner": {
    "type": "organization"
  },
  "type": "plugin_marketplace"
}
```